**Q: Our self-hosted runner's log shows `could not read context source`, and the Claude Code session started without one of its repos. Shouldn't the start have failed?**

It used to: before v2.1.311, the session start failed in this case. In self-hosted environments (public beta on Team and Enterprise plans), that line means the git host kept answering HTTP `429`, or a wrapper you installed as `git` kept exiting `75`. On a runner with no `checkout` hook, a repository that the session only reads from can be skipped, unless it's first among the session's repositories.

To retry, start a new session. The runner also tries that repository again each time this session starts on a runner. The similar line `could not access context source` is different: it reports that the git host refused access.